Claude Code runs on three operating systems: macOS, Linux, and Windows. Anthropic lists all three as supported platforms for its coding tool and points readers to a separate set of full system requirements for more detail. A developer on any one of these systems can download Claude Code and use it there.